A team shipping a spreadsheet assistant deploys on Friday with a polished system prompt and one reworded tool description. Chats opened on Thursday start failing, and someone proposes rolling everything back to the launch-day prompt.

For Claude API models with preserved thinking, such as Claude Opus 5.5, a release that alters `system` or `tools` counts as an edit to conversations in progress and can invalidate their thinking blocks. Even the patch that makes your code append-only can be such an edit.

Pin versions per conversation. Each running chat keeps receiving the `system` and `tools` from its last successful request, because its newest thinking was produced after that version. The launch-day rollback would invalidate that thinking wherever a chat has since succeeded on a later version. New conversations are where the updated prompt and tool list belong.